Brevity caps, instructions that restrict reply length in a Claude prompt, cut cost by one mechanism: the replies get shorter. That makes a cap a reply-quality tradeoff and not a free win, and the tradeoff should be surfaced to whoever owns the app. When reporting the result of a cost-reduction round that used a cap, give the change in median reply length alongside the cost saving.